Which figure should top the write-up after a search finds a cheaper Claude model and effort pairing? The round that chose the winner can sit at the favorable end of a spread. In one measured frontier-hard migration, the cheapest selection pass read -48% against the old-model baseline, while fresh runs averaged -43%, both on the eval harness's token ledger. The figure to lead with comes from fresh runs registered in advance and executed after selection, known as the pre-registered confirm.